`LevelFormat.BULLET` is the constant from the `docx` JavaScript library that a bullet list level takes as its `format`. The docx skill tutorial `docx-js.md`, part of the resume-generator demo in anthropics/claude-agent-sdk-demos, labels it critical to use this constant and not the string "bullet". `LevelFormat` is imported from `docx`, and the constant appears in a level inside the Document's numbering config:

```javascript
// CRITICAL: Use LevelFormat.BULLET constant, NOT the string "bullet"
levels: [{ level: 0, format: LevelFormat.BULLET, text: "•", alignment: AlignmentType.LEFT,
  style: { paragraph: { indent: { left: 720, hanging: 360 } } } }]
```